A promise that resolves to a boolean, written `Promise<boolean>`, is what two of the six methods in the Zoom Meeting SDK React Native wrapper hand back. Both concern initialization of the SDK. In the signatures recorded by the Zoom plugin in Anthropic's knowledge-work-plugins repository, the method with no arguments is `isInitialized()`, and the method that takes a config is `initSDK(config)`.

```ts
isInitialized(): Promise<boolean>
initSDK(config): Promise<boolean>
```